A developer at a company that sells scheduling software is onboarding a hotel chain. The chain has supplied its own KMS encryption key, and he wants that key usable only in the Claude Workspace that belongs to the chain, not in another client's Workspace.

The `user_profile_id` parameter of Create External Key (beta, `POST /v1/organizations/external_keys` in the Claude API) does this. A user profile represents one of your customers, and a customer's key should be bound to that customer's user profile. He puts the chain's profile ID in the request body alongside `provider_config`:

```json
"user_profile_id": "uprof_01SDCCSbTxrXDpWc1phhtcfK"
```

A key bound this way can only be attached to a Workspace that has the same user profile. The binding cannot be changed later, so he should confirm that the ID is the hotel chain's before sending the request.